`max_tokens=1` combined with a prefill (an `assistant` message last in `messages`) limits a multiple-choice answer to its letter on Claude Opus 4.5, which is deprecated on Anthropic-operated platforms. In this Python SDK request, the response's `text` is `C` and `stop_reason` is `max_tokens`. A longer answer needs a higher `max_tokens`.

```python
import anthropic

message = anthropic.Anthropic().messages.create(
    model="claude-opus-4-5-20251101",
    max_tokens=1,
    messages=[
        {
            "role": "user",
            "content": "What is Latin for ant? (A) Apoidea, (B) Rhopalocera, (C) Formicidae",
        },
        {"role": "assistant", "content": "The answer is ("},
    ],
)
print(message)
```